Changing from Claude Pro to Max, or between any two of Pro, Max and Ultra, leaves a subscriber's doubled holiday usage intact. The plan change that carries a risk is a move to Team, which may cost the user the benefit when it happens after 10am PT on December 21, 2026. The benefit in question is the 2x usage of Anthropic's Holiday 2026 usage promotion.